Chats, tasks, and Code sessions in Claude Desktop on third-party (3P) all go through a separate signed program that the app starts once someone works in the Claude or Code tab. Where the program lives depends on how the app was installed. With the Windows offline installer it sits in the installed app package, and otherwise it is stored beneath the app's user-data directory. This program is called the agent helper.